# Troubleshooting: every search result citation returns the whole document

**Applies to:** `search_result` content blocks in the Claude Messages API with `citations.enabled` set to `true`.

**Symptom.** Your RAG (Retrieval-Augmented Generation) application displays `cited_text` next to each claim. Whichever detail Claude used, the quoted passage is the entire retrieved document, and every citation shows `start_block_index: 0` and `end_block_index: 1`.

**Cause.** The document was sent as one text block:

```json
"content": [
  { "type": "text", "text": "Authentication: All API requests require an API key. Rate Limits: The API allows 1000 requests per hour per key." }
]
```

A `search_result_location` citation points at a range of blocks in the result's `content` array, and `cited_text` is the text of that range. Claude cites complete blocks and not substrings inside them. With a single block there is only one range available, so each citation of that result brings back everything.

**Fix.** Break the document into shorter, focused text blocks before you send it:

```json
"content": [
  { "type": "text", "text": "Authentication: All API requests require an API key." },
  { "type": "text", "text": "Rate Limits: The API allows 1000 requests per hour per key." }
]
```

A citation can now cover the rate limits block alone, and `cited_text` then holds just that sentence. The smaller the blocks, the tighter the passage that a citation can identify.

**Related behavior.** Custom content documents in the Citations feature follow the same model, in which a citation spans a range of blocks that you supplied. If you have worked with those documents, apply the same reasoning about block size to search results.